**Structured output generation failures in the Claude Agent SDK**

Structured outputs in the Claude Agent SDK let you supply a JSON Schema, through `outputFormat` in TypeScript or `output_format` in Python, and receive validated JSON when the agent finishes. Generation can fail if the agent is unable to produce valid JSON that matches that schema. Three situations typically cause this: the schema is too complex for the task at hand, the task itself is ambiguous, or the agent uses up its retry limit while attempting to fix validation errors. In that case the run ends with an error instead of structured data.